The response object of the Claude API's Remove User endpoint (`DELETE /v1/organizations/users/{user_id}`) has three fields on success: `type`, `user_id` and `id`. The `type` field gives the deleted object type, which for Users is always `"user_deleted"`. The `user_id` field is a string, and `id` is a deprecated string field carrying the same value as `user_id`.